Using an AI in research does not require giving it the entire job. A scientist can look at every piece of work separately and sort its parts into those kept in their own hands and those passed to the AI. Making that decision well has a name in the AI Fluency for Scientists (beta) course on Claude Academy: it is called delegation.